A SaaS team that wants its product to be data-ready needs its codebase examined, a plan for what to track, and code that carries out that plan. In the Claude plugin marketplace, the plugin that covers those three jobs with AI agents is Product Tracking Skills, which presents itself as a complete workflow for product analytics instrumentation.